Recommended Actions is the seventh and final numbered part of the brief that the competitive-brief skill creates in Anthropic's marketing plugin (knowledge-work-plugins repository). It calls for 3-5 specific, actionable recommendations based on the analysis. Two kinds of action are named: quick wins, meaning things the user can act on this week, and strategic moves, meaning longer-term positioning or content investments.